**Phoenix by HG Insights: an overview**

Phoenix by HG Insights is a plugin listed in the Claude marketplace on claude.com. Its one-line description reads "AI-powered B2B data intelligence & analytics." B2B stands for business-to-business, and the data that Phoenix supplies to Claude is data about companies.

According to its listing, Phoenix gives Claude access to two kinds of B2B data. The first is technographic data, meaning information about the technologies a company uses. The second is firmographic data, meaning information that profiles a company as an organization. The listing says that access to this data enables analysis in three areas: technology adoption, competitive intelligence and market insights.

Users of Phoenix work by querying the data. The listing names three subjects for detailed queries:

1. what technologies companies use;
2. the spending patterns of those companies;
3. their firmographic profiles.

The first and third subjects correspond directly to the two data types. A question about which technologies a company uses is a technographic question, and a request for a company's profile is a firmographic one. Spending patterns are a further subject that users can query alongside those two. An analyst studying technology adoption with Claude could therefore ask Phoenix what a given company uses, how it spends and what its firmographic profile looks like, all through the same plugin.